The saved `ca.crt` and `ca.key` of your old certificate authority (CA) let a Docker Compose Claude Enterprise MCP tunnel go back, provided that CA is active and has more than 90 days left. Point `/path/to` at the old files and rerun this in the deployment directory (first host, if you added hosts):

```bash
sudo install -m 0400 -o 65532 -g 65532 /path/to/ca.crt /path/to/ca.key data/own-ca/ &&
  docker compose run --rm -T setup
```

Repeat the certificate check and reload, and copy to each added host. Finish before anyone revokes the new CA, leave the old one unrevoked, then revoke the unused certificate.